# Secrets inventory for an MCP tunnel stack

Use this inventory to track the sensitive material in an MCP tunnel deployment. MCP tunnels, in research preview on Claude Platform, route traffic to MCP servers in your private network through a tunnel stack that you operate. The stack gets its credentials in one of two modes: programmatic access, which is recommended, or manual, which is fully supported.

| Item | Programmatic access | Manual |
| --- | --- | --- |
| Tunnel token | The stack fetches it through the Tunnels API. | You reveal it with the eye icon next to **Token** on the tunnel detail page and give it to the stack as a secret. |
| CA certificate | The stack generates it locally and registers it. | You generate it and register it on the tunnel. |
| Server certificate | The stack generates it locally. | You supply it to the stack as a secret. |

**What reaches Anthropic under programmatic access.** The CA's public certificate is the only certificate material the stack registers. The private key is created in your environment and never leaves it.

**What automation leaves with you.** Programmatic access does not take over key protection or renewal. Assign an owner to secure the private keys, and schedule renewal of the server certificate before its expiry date.

**Handling the token by hand.** In manual mode a person copies the token out of the Claude Console, so treat that value as a secret from the moment it is revealed.

**Who can change these items in the Console.** Token rotation and certificate management require the admin role in your organization, as do creating and archiving tunnels. The developer role can view the **MCP tunnels** page and tunnel details without modifying them.